Some Claude features are unavailable on partner-operated platforms, so a model upgrade for code running there should leave out the changes tied to those features. It should also keep each platform's own way of writing model IDs, which on Amazon Bedrock includes the `anthropic.` prefix. The `claude-api` Agent Skill does both when a developer runs `/claude-api migrate`, because that subcommand detects the cloud platform in use.